Allowing some domains while also blocking others through the server-wide settings isn't possible on self-hosted Claude Managed Agents. An operator chooses between naming what every agent may read and naming what none may read. Whichever approach wins, queries keep going out to the search service, because domain lists don't limit them. Naming what's permitted is done with `web_tools.allowed_domains`, and naming what's forbidden is done with `web_tools.blocked_domains`.